Kenji's error handler for a workspace provisioning script treats every 403 the same way and prints "forbidden." He wants more specific messages when adding an automated identity to a workspace fails, so he needs to know where a finer-grained code appears.

For the Claude API's Create Service Account Workspace Member endpoint, `POST /v1/organizations/workspaces/{workspace_id}/service_accounts`, the specific code is the value of `error.details.error_code` in the response body. The endpoint can return `sandbox_egress_restricted` there, with HTTP status 403. It can also return the general HTTP errors that any method can return, so Kenji keeps his generic handling as a fallback and adds a branch that reads `error.details.error_code` and checks for `sandbox_egress_restricted`.

The endpoint requires an OAuth access token with the `org:admin` scope and does not accept Admin API keys.